**Budgeting tokens for a browser plus bash agent**

*Request has `browser_toolset_20260801`, the bash tool, the text editor tool and two custom tools. Total tool overhead = 6,600?*

No, 6,600 is only the browser part. That approximate figure (about 6,670 input tokens on Claude Sonnet 5, about 6,610 on other supported models) covers the browser use tool's default member definitions and the tool use system prompt. The bash tool and the text editor tool each carry token costs of their own, and so do your two custom tools. The same would hold if you added the computer use tool. Look up each Anthropic tool's cost separately, or check the response `usage` for the exact count of the combined Messages API request.